**Would raising effort to `xhigh` guarantee that Claude thinks at each step of my agent's tool loop?**

No effort level guarantees that. A Claude API request that does nothing but process tool results can skip thinking at any effort setting, and `xhigh` and `max` are no exception. Claude weighs the need for thinking afresh on each request in the loop.

The usual pattern is front-loaded: the first request after the user's input typically carries most of the reasoning. An agent trace with a substantial `thinking` block at the start and none on some later tool-result requests is consistent with normal behavior. Write your loop, and any tests around it, so that a response without a thinking block is accepted.